Reading every session history by hand is one way to learn whether agents misuse their access to internal systems, credentials, or code. A team running self-hosted Claude Managed Agents can avoid that work by turning on risk detection, which can surface the misuse. The same feature suits teams that want guidance on fixing a risk, or that need a repeatedly risky agent stopped through automatic pause.